**Architecture decision record: separating the billing and support agents**

*Status:* accepted. *System:* self-hosted Claude Managed Agents, with vault credentials (secrets that agents use to reach outside services) kept in AWS Secrets Manager.

**Context.** The billing group and the support group each want agents that call their own services, and neither group may be able to reach the other's credentials. Both plan to use environment variable credentials, where the sandbox holds a placeholder and never the secret itself.

**Decision 1: two deployments.** The server uses one identity toward the secret manager, and that identity reads the whole prefix. A shared deployment therefore can't keep the groups apart. Each group gets its own deployment, its own identity and its own prefix. On Azure Key Vault, each would get its own key vault.

**Decision 2: fix the `secret_store` values now.** The server stops finding the secrets it already wrote if `type`, `prefix`, `region`, `project`, `vault_url`, `mount` or `namespace` changes. The last two are optional HashiCorp Vault settings. Removing the section, or pointing `address` at another Vault, has the same result, and only the old values bring those secrets back. Billing's block:

```yaml
secret_store:
  type: aws_secrets_manager
  region: us-east-1
  prefix: cma-server/billing/
```

**Decision 3: turn on `cma-egress` in both deployments.** This egress gateway is a proxy between the sandboxes and the internet. It is off by default, and the server accepts environment variable credentials only while it is on. It puts the real value into requests to the hosts that a credential lists.

**Consequences.** Sandboxes will reach the internet through the gateway alone, and the gateway will connect only to hosts in the server's `egress.allowed_hostnames` setting. Each group must supply exact public hostnames without wildcards, including every host that its agents' commands download from.